**Q: A colleague's script pipes `printf` into `ant beta:vaults:credentials create`. Pipes into `ant` can be missed, so should I "fix" it with a here-string?**

Leave it as written. For this Managed Agents (beta) command, the required `auth` field holds a secret, and a here-string (`<<<"$body"`) can write the body to a temp file. The pipe is the recommended form here:

```sh
printf '%s' "$body" | ant beta:vaults:credentials create ...
```

Your concern is valid in general: Anthropic's `ant` CLI checks stdin once, waits at most 10 ms, and can send a request without a late body, giving no warning. In this case `auth` is required and travels in the body, so if `ant` misses the piped data, it stops and sends nothing. For bodies with no secret in a required field, a here-string remains the way to pass captured output.